**How to turn on Enterprise Frontier Safeguards for a Claude Platform on AWS workspace**

These steps assume that your organization has access to Enterprise Frontier Safeguards (EFS, in beta), has no Legacy Zero Data Retention arrangement, and has already connected a bucket. Make every selection first and save a single time at the end.

1. Open the Data retention page in the Claude Console. At the top, switch from **Organization** to the workspace you created for EFS.
2. Select the **Enterprise Frontier Safeguards** card. Stay on this page and don't save yet.
3. Under **Sealed Safety Data storage**, select your bucket. Anthropic sends prompts, responses, and model reasoning there, encrypted in Anthropic's format. Your team can't read that data, even though the bucket is yours.
4. Under **Safety Case and Transcript storage**, select your bucket again. This is where the Transcripts and Safety Cases that your team can read are sent. Fill it in even when the Claude Console labels it optional. EFS needs a bucket there, and a blank setting might make the save fail or leave Anthropic Human Review on.
5. In another tab, open the Compliance page and confirm that the **Compliance API** toggle is on. Do this before sending requests and leave it on, since requests sent while it's off might never get a Transcript, even after you switch it on.
6. If you want your own encryption, select a key that you've created and registered under **Encryption key**. You can't detach it later, and it turns off some features.
7. Save.